# Troubleshooting: You Accept Good-Looking Claude Artifacts Without Checking Them

**Symptom.** You brief Claude carefully on Claude.ai, receive an artifact (code, a document or an interactive tool) that looks complete, and move on without checking facts, gaps or reasoning.

**Is this common?** It matches a pattern in Anthropic's AI Fluency Index report, published February 23, 2026. Comparing 1,209 artifact conversations with 8,621 non-artifact ones, the study found that description and delegation behaviors, the ones that direct the work, went up when artifacts were involved. Each of the three discernment behaviors went down: identifying missing context, checking facts and questioning reasoning. Users put more effort into steering Claude at the start and showed less critical evaluation of the polished result.

**Fix at the moment of delivery.** Use a good-looking output as your cue to stop. Ask whether it is accurate, whether anything has been left out, and whether the reasoning holds up.

**Fix at the start of the next conversation.** State explicitly how Claude should work with you. The report offers these sample instructions:

- "Tell me what you're uncertain about."
- "Walk me through your reasoning before giving me the answer."
- "Push back if my assumptions are wrong."

**Will the check matter less as models improve?** The report argues the reverse. The more capable AI models become at turning out polished-looking work, the more valuable the ability to evaluate that work critically will be. The evaluation can happen in direct conversation or through other means.